**The `Select` keybinding context**

`Select` is the Claude Code keybinding context for generic select and list components. It has eight actions:

| Action | Default | Effect |
| :- | :- | :- |
| `select:next` | Down, J, Ctrl+N | Next option |
| `select:previous` | Up, K, Ctrl+P | Previous option |
| `select:pageUp` | PageUp | Up one page of options |
| `select:pageDown` | PageDown | Down one page of options |
| `select:first` | Home | First option |
| `select:last` | End | Last option |
| `select:accept` | Enter | Accept the selection |
| `select:cancel` | Escape | Cancel the selection |